A training coordinator already pulled her projects from Claude for Government Web into Claude Desktop on her new laptop. Now she has a zip file of Claude Desktop data exported from the old laptop, where she had run the same web import, and she hesitates because she doesn't want two copies of every course project.

Using both imports is fine. When the web import has already run on the new computer, the zip file import makes Claude Desktop list the projects that are in both. Select **Merge into existing**, and each project appears once.

She starts the zip file import from **Settings > Import & export** with **Import**, then **Choose file**. It needs Claude Desktop 6.6395.0 or later and an organization that allows export and import between computers.